The new Claude experience, which merges Claude Cowork and chat, lets a user hand Claude a whole task by describing the outcome. Claude works through the steps on its own: searching the web, reading the user's files, running code, and putting the results together. The user doesn't have to break the work into steps or pick a mode first. Several tasks can run at the same time, and a quick question still gets a quick answer. The experience is available on Pro, Max, and Ultra plans, and on Team and Enterprise where Chat and Cowork unified is turned on.